**Q: My MCP server is halfway through handling a tool call and needs to know the client's workspace folders. How does it ask for them?**

Under Model Context Protocol (MCP) version `2026-07-28`, the folders that a client exposes as relevant are called roots, and a server obtains them while processing a client request by returning an `InputRequiredResult`. This result tells the client that more input is needed, and its `inputRequests` field carries the request for roots:

```json
{
  "method": "roots/list"
}
```

The client then retries its original request with the roots included. Your server SHOULD first check that the client declared the `roots` capability. Roots is also deprecated as of `2026-07-28`: for a new server, take the folder as a tool parameter, a resource URI, or server configuration.